**Q: We're writing naming conventions for custom tools in Claude Managed Agents. Are any names reserved?**

Three kinds are off limits, and each returns a 400 error. A custom tool's name can't begin with `mcp__`, can't begin with `ant__`, and can't equal the name of a built-in agent tool: `bash`, `read`, `write`, `edit`, `glob`, `grep`, `web_fetch` or `web_search`. A name such as `get_weather` is fine.

Audit your existing agents for the `ant__` prefix too. An agent that already stores an `ant__` tool accepts only one kind of update, one that sends `tools` without that tool. A new session that would run with such a tool is refused with a 400, so remove it from `tools` first.